**Once I've shared something personal with an AI, do I have any say in where it goes, or is it out of my hands?**

In most cases you have a say. The Claude Academy video tutorial "What does AI know about me?" follows shared information through the four places it can end up, and it says that at every point along the way there is usually a setting that puts you in control. That path covers information that lasts only for the conversation, information that persists inside the product, and the small amount that could reach further. The tutorial says "usually", so a setting is the normal case at each point, but it isn't guaranteed.